At a publishing house, Gareth's manuscript agent sometimes has its workspace locked by an editor while it is midway through a series of tool calls. He doesn't want to wait for the editor to type something before Claude learns of the lock.

A hook in the Claude Agent SDK fits this. A `UserPromptSubmit` or `PostToolUse` hook callback can return `additionalContext`, which is text for Claude to read. Gareth writes it as a factual statement:

```text
The workspace is now read-only
```

The SDK inserts that text into the conversation at the point where the hook fired. The system prompt that Claude Code recorded on the session's first request stays unchanged. Editing `systemPrompt` and resuming wouldn't serve him, because by default the new text takes effect only after the session is compacted or in a new session.